**Project tags work forward in time only**

Project tags are labels, such as `team` set to `legal`, that a Claude Enterprise organization puts on claude.ai projects to classify usage and cost. A tag is counted in reports from the moment it is set and does not reach back to earlier usage. For that reason a project should get its tags before anyone begins working in it. Reports don't update instantly either: a tag change can need some hours to appear. The Admin API for setting project tags is in beta for eligible Claude Enterprise organizations.